How does a requirement like "cite the page number for every claim" reach each agent in a dynamic workflow run? In Claude Managed Agents (beta), the agent writes the workflow, and the workflow contains the prompts for its agents. The developer's part is to ask for verbatim delivery and afterward search the workflow for the requirement's own words to see whether they appear. The wording that asks for this goes in the system prompt: "state this to every agent word for word".